**Briefing: Claude Enterprise at Cyera**

**Company.** Cyera operates in cybersecurity, is based in North America and is classed as large in Anthropic's Claude Enterprise case study, where AWS appears as the partner. The company's AI Security platform finds and classifies data wherever it resides and tracks which identities and AI agents are able to reach it.

**Deployment.** Roughly 1,500 employees treat Claude as their default way of working. Claude Code serves R&D, while Claude Cowork serves all other staff.

**Rollout.** Following a short pilot with leaders from across departments, Cyera's AI team took 17 days to roll Cowork out company-wide. The case study credits rapid adoption to a full day of livestreaming that showed the tool's capabilities, twice-weekly office hours, 20 department-specific sessions, and close work with the data and RevOps teams.

**Usage.** Weekly active usage of Claude Enterprise reached 88%, a figure that includes the newest hires. Steve Klementowski, Cyera's VP of AI, said that someone three weeks into the job used Claude to make an initial pass at responding to a 60-page request for proposal (RFP).

**Analytics.** The whole company gained self-service data analytics through Claude. Queries run over a governed Snowflake semantic layer, which the data engineering team assembled from 40 documented tables arranged by department. The team paired the layer with a built-in skill covering Cyera's own definitions and conventions.

**Legal.** Cyera's lawyers received a Cowork plugin containing 20 playbooks. It pre-reviews inbound non-disclosure agreements (NDAs), assessing vendor terms against Cyera's positions and drafting response bullets for a lawyer to review and send.